"I don't know what I don't know" is the mental hump that Ophir Prusak, from Product Marketing at n8n, said newcomers face. n8n has thousands of templates, yet many people arrive with unique use cases that no template fits, and they need somewhere to begin. Experienced engineers want something else: about 80% of the target workflow assembled for them so they can focus on refinement instead of construction. A Claude customer case study credits both benefits to n8n's Claude-powered AI Workflow Builder.